**Seeing thinking text in a Claude Haiku 5.5 response**

You may want to log or show the text of the `thinking` blocks that can lead a Claude Haiku 5.5 response, only to find that they carry none. The blocks appear because this model, released on October 7, 2026, has adaptive thinking on by default and pairs it with the effort parameter. Adding `budget_tokens` is the wrong remedy: manual extended thinking can produce a 400 error here. The setting that brings the text back is `thinking.display`, with the value `"summarized"`.